Two designers on a sales analytics team keep arguing over their dashboard, feature by feature, about what gets a button and what the user should type to Claude. The dashboard is an MCP App, meaning an interactive interface that appears within a Claude conversation.

One rule settles these cases. If an interaction requires language understanding or generates a response from Claude, it goes through chat. If it is a direct UI action on content the app already controls, the app handles it.

Applied to the dashboard, filtering the displayed deals by region acts directly on data the app already shows, so it is an in-app control. Clicking a data point on the revenue chart stays in the app for the same reason. Asking why revenue dipped in one region needs language understanding and produces a reply from Claude, so the user types it in the chat input, as they would a request to redo the analysis.